The browser use tool in the Claude API includes page-aware member tools, which are the individual tools inside the browser toolset. Examples are `read_page`, `find`, `form_input` and `get_page_text`. Claude calls them alongside clicks and typing while working in a browser that the application controls. Because of these member tools, Claude can act on element references in addition to pixel coordinates.